# Noise, Guardrails and What Follows a Quality Climb

Scores from an eval move a little for reasons unrelated to any code change. The final report of a `/claude-api hillclimb` run, which iterates on a Claude-powered app against a fixed eval, accounts for this noise at two levels.

The first level is the headline. The outcome of the run is the change in test-split score between the baseline and the winning round, where the test split is the set of cases held out from iteration. Both scores are printed with a confidence interval. Two signals show that the change cannot be told apart from zero: the intervals overlap, or a paired test over cases fails to reach significance. Either one means the report says so directly and recommends that the change not be merged.

The second level is the per-round table. Each row gives the round, a one-line summary of what changed, the train and test scores, and the guardrail columns, which are the other metrics tracked beside the score, shown with their ratios to baseline. A delta earns a flag only by clearing noise. Those that fall short are greyed out or left off, which keeps the reader focused on real movement.

Suppose the goal was quality, the test gain is significant, and the user still finds the app too expensive or too slow. Because the climb targeted neither cost nor latency, the report names a follow-up workflow. For spend it is `/claude-api cost-optimize`, which begins with where the money goes instead of with eval failures. For speed it is `/claude-api latency-optimize`, which begins with where the time goes. Each one runs the same eval to verify that quality holds while it makes its changes.